Setup errors of Claude Code's self-hosted Agent Proxy come with one standing instruction that holds whichever error you are fixing: keep the proxy and its rules in place while you work. On the network side, open only the paths that the Agent Proxy documentation lists. Removing the proxy, dropping its rules, or opening additional paths is not part of the fix.